On his first afternoon with a fresh notebook, a data analyst wants to try giving each of his documents its own question-answering agent powered by Claude. He installed only the main LlamaIndex library and is unsure what else he needs before importing the Claude and embedding classes.

The Claude Cookbook recipe "Multi-document agents" (published March 2, 2024), a Python notebook, begins by installing three packages:

```python
%pip install llama-index
%pip install llama-index-llms-anthropic
%pip install llama-index-embeddings-huggingface
```

Besides `llama-index` itself, the list has one package for the Anthropic LLM integration and one for Hugging Face embeddings. The recipe later imports `Anthropic` from `llama_index.llms.anthropic` to use Claude Opus 5.5, and `HuggingFaceEmbedding` from `llama_index.embeddings.huggingface` to embed the documents. The analyst runs all three install lines before moving on.